Claude Desktop Import is the name shown on the claude.ai authorization card when a user signs in from the import wizard of Claude Desktop on third-party (3P). The card says that Claude Desktop Import would like to connect to the user's Claude chat account and offers an **Authorize** button. Clicking it grants a single permission: a one-time export of the user's own data. No other permission comes with the authorization.